**Keeping context when reasoning is encrypted**

To carry context forward after an extended thinking response in the Claude API, a developer sends Claude's complete message back in future conversations. This works even when the reasoning arrived unreadable after being flagged by internal safety systems, because the real thinking is still present, only encrypted. The encrypted container that preserves this context is the redacted thinking block.